Retrieving information about interviews through Claude is covered by three tools named `get_interview_plan`, `get_interview_details` and `get_upcoming_interviews`. Four related retrieval tools are `get_candidate`, `get_job_pipeline`, `get_pending_tasks` and `get_submitted_feedback`. All seven come with the Ashby plugin, which is listed in the Claude marketplace and connects Claude to recruiting data.